A wedding-seating planner's developer wants a quick answer on how much reasoning the job needs. She opens one long session, asks for a chart, turns the depth down, asks again, and rewords a constraint along the way. The second chart costs more than she expected.

Two things spoiled that comparison. Changing top-level effort in the middle of a Claude API session invalidates the prompt cache, the stored prefix that makes repeated input cheaper, so the cost figures are distorted. The reworded constraint also added a second variable. A fair effort sweep, on a model that exposes effort, uses one model throughout, gives each level a separate session, and sends byte-identical requests except for `output_config.effort`:

```json
{"output_config": {"effort": "low"}}
```

```json
{"output_config": {"effort": "high"}}
```

With everything else fixed, a difference in quality or cost can be read against effort alone.